Nadia just inherited six repositories from another team. She wants an honest list of their problems before anyone changes a line. Earlier she also asked which Node version one service uses, and Claude launched a whole separate task to answer it.

Both situations are handled with plain sentences in the conversation of a Claude Code project, a feature in public beta on Pro, Max, Ultra, Team, and Enterprise plans in which Claude starts a thread for each piece of work. For the audit, she writes "Tell me what's wrong in these repositories and don't fix anything yet". That lets her go through the findings before any of them becomes a thread. For the version question, she writes "Answer that here instead of starting a thread", the correction to use when Claude starts a thread for something meant as a quick question.